"I set the floor plan's location when I created the session, but my script never sees it." The developer of a real-estate listing generator is parsing the JSON that arrives on his launch script's standard input, and the path is nowhere in it.

That JSON is the work item, the unit that `ant beta:worker poll --on-work` claims from the work queue of a self-hosted environment in Claude Managed Agents (beta). A claimed work item carries the session ID but not the session's metadata, so file references can't be read from it.

The ID is the key to the missing data. His script should take it and call `GET /v1/sessions/{session_id}`, then read `metadata` (`Metadata` in C# and Go) from the retrieved session. With the path in hand, it stages the floor plan into the working directory before any tool runs.